**Q: Do I have to configure networking before my Claude Code project's threads can install dependencies?**

Usually not. For cloud threads, the worker sessions that a Claude Code project runs in the cloud, the project's cloud environment supplies four things: network access, environment variables, network secrets, and installed tools. The default environment can already reach common package registries. You only need to look at the environment when the work requires something beyond that, namely another domain, a secret, or a tool that doesn't come preinstalled. Projects are in public beta on Pro, Max, Ultra, Team, and Enterprise plans.